**Q: New to MCP here. If the "task created" message gets lost on a bad connection, does my client just sit there waiting forever?**

It shouldn't. SEP-1686, the Model Context Protocol tasks proposal created 2025-10-20, has the server send `notifications/tasks/created` when a task is ready for polling, and it anticipates that the message can be lost in transit on a degraded connection. Its advice is that clients should implement reasonable timeout behavior and fall back to the original request's response.

That fallback is available because tasks augment a request without replacing it, so the request still gets a response eventually. SEP-1686 is kept as a historical record of the experimental tasks feature in the `2025-11-25` specification, and the current specification is the authority on requirements.